**If I ask Claude Cowork to compare our revenue growth with the economy, what do I end up with? Just text in the conversation?**

You get files as well as a written comparison. For a revenue-versus-economy analysis built from board decks and FRED, an economic data site, Claude Cowork can produce a comparison chart as a PNG image that's ready to place in a deck, plus a Markdown summary with talking points for the board discussion. In one example run, the files were named:

```text
Revenue-vs-Economy-Chart.png
Economic-Context-Summary.md
```

Claude's reply in that run also laid out quarterly revenue, GDP growth and inflation (CPI), and a short takeaway on how company growth compared with GDP. Both files are saved to your folder on your computer.